# Design note: a Java command-line tool that reports progress per page

**Goal.** An internal tool prints the message batches returned by the Claude API and writes a divider line after each page of results. It uses the synchronous client of the Anthropic Java SDK.

**Option considered: auto-pagination.** Calling `autoPager()` on a `BatchListPage` walks through results one item at a time and requests further pages on its own. It works in a `for (MessageBatch batch : page.autoPager())` loop, or as a stream, for example `page.autoPager().stream().limit(50).forEach(...)`. Both forms hand over items across all pages, which suits code that has no interest in where a page ends.

**Option chosen: manual pagination.** The divider has to appear at page boundaries, so the tool drives the paging itself with three methods. `items()` holds the current page's entries, `hasNextPage()` reports whether more exist, and `nextPage()` fetches them.

**Timeout.** An operator should not wait long on a stalled call. Setting `timeout` on the client builder makes the duration the default for all method calls, so it is written once.

```java
import com.anthropic.client.AnthropicClient;
import com.anthropic.client.okhttp.AnthropicOkHttpClient;
import com.anthropic.models.messages.batches.BatchListPage;
import com.anthropic.models.messages.batches.MessageBatch;
import java.time.Duration;

AnthropicClient client = AnthropicOkHttpClient.builder()
    .fromEnv()
    .timeout(Duration.ofSeconds(30))
    .build();

BatchListPage page = client.messages().batches().list();
while (true) {
    for (MessageBatch batch : page.items()) {
        System.out.println(batch);
    }
    System.out.println("-----");

    if (!page.hasNextPage()) {
        break;
    }
    page = page.nextPage();
}
```